**Why is there no tool-call column in hillclimb's status table? The eval came from `/claude-api build-eval`, and I expected every metric to be listed by default.**

Only picked metrics get columns. When `/claude-api build-eval` asks which side-channel metrics (per-case measurements besides output quality) matter for your Claude app, your picks are stored as `perf_fields` in `_state.json`. Anything in `perf_fields` shows as a column in two places: the report's full viewer and hillclimb's status table. A metric that you didn't pick appears in neither.

So check whether `perf_fields` includes tool-call count. If it was left unpicked, that explains the gap, and you should find the column missing from the report's full viewer as well.